**I drive Claude Code through Remote Control. Is there any control over how long a dialog waits for my answer?**

Yes, the `dialogExpiry` key in Claude Code's settings is that control. It sets the deadline for dialogs that Claude Code forwards to a remote client, such as a Remote Control or SDK host. The same deadline covers the approval dialog shown for a held cross-session message. You need Claude Code v2.1.224 or later for the key to be available.

```json
{
  "dialogExpiry": "10m"
}
```

Two kinds of prompt sit outside it: permission prompts and `AskUserQuestion` questions. Each of those has its own flow, so changing `dialogExpiry` won't alter how long they wait. Put the key in user or managed settings.